**Q: Subject line rules for emails from Common Room's compose-outreach skill?**

The outreach formats guide in the Common Room plugin's compose-outreach skill asks for a subject line of 4-8 words. It should be specific and curiosity-inducing, and it should reference the hook directly, meaning the particular thing about the prospect that prompted the email. The guide's own example is "Question about your [feature] usage", where the bracketed placeholder stands for the feature the prospect's team has been using. The same guide lists vague subject lines such as "Following up" and "Quick question" among the things to avoid. Common Room is a partner-built plugin in Anthropic's knowledge-work-plugins repository.